**Q: To compare two photos with Claude on Amazon Bedrock, I have to stitch them into one file first, right? I thought it was one image per message.**

There is no need to stitch them. A single user message can hold several images: add one image part per picture, then your question as a text part. Claude can analyze relationships between the images, compare them, or answer questions that depend on more than one visual input.

In Python, with the bytes of two files already read into `first_bytes` and `second_bytes`, the message parts look like this:

```python
[
    {"image": {"format": "png", "source": {"bytes": first_bytes}}},
    {"image": {"format": "png", "source": {"bytes": second_bytes}}},
    {"text": "Is there a common theme between both images?"}
]
```

Keep the request within the limit of 20 images, counted across all its messages.